The verify role, `anthropic-efs-${RoleDigest}-verify` (the template substitutes `${RoleDigest}`), serves "Test setup" and later checks on a customer-held Amazon S3 bucket for Enterprise Frontier Safeguards (EFS) on Claude Platform. It can read the bucket's configuration, including location, versioning, lifecycle, encryption, public access block, ownership controls, Object Lock, replication, inventory and bucket policy. It also reads the bucket's tags and Intelligent-Tiering configuration, lists reports under `inventory/`, and calls `kms:DescribeKey` on the bucket's KMS key.